# Listeners and tokens in a React Native Zoom Video SDK integration

The Zoom plugin is a partner-built Claude plugin in Anthropic's knowledge-work-plugins GitHub repository, made for planning, building and debugging Zoom integrations. Its video-sdk skill contains a page titled "Lifecycle Workflow", which recommends how a React Native app should use the Zoom Video SDK from startup to shutdown.

The recommended flow has six steps. The app first initializes the provider/SDK config and then registers SDK event listeners. Third, it joins the session with a JWT token signed by the backend. Once joined, it drives media and features through helpers and reacts to event callbacks for UI and session state. The sixth step is to leave the session and clean up SDK resources.

Event handling appears twice in that flow. An event listener is the app's registration to be told about an SDK event, and an event callback is what the app then reacts to. Registration is step two: the skill places `addListener(EventType...)` after `initSdk` and before `joinSession(joinConfig)`, so the listeners are already in place when the join call is made. Reacting is step five, where the app uses the callbacks to update its UI and its session state.

Step three involves two parties. The React Native app makes the call, `joinSession(joinConfig)`, while the JWT token (a JSON Web Token) used for the join is signed by the backend. In the skill's recommended flow, signing is therefore the backend's job and joining is the app's.